Imagine a member with the **Custom** role type in claude.ai who holds one custom role with **Owner access** and another with **Can view** for Security posture. That member can see the Security posture page, attest, clear attestations, and turn the page off and on. The reason is that the first matching source of access applies, checked in this order: **Owner**, **Primary owner**, or **Owner access**; next **Can manage**; last **Can view**.